**Why reviewed plugin files may not stay the same**

The plugin files you read before installing a Claude Code plugin aren't guaranteed to remain as you saw them. They can be changed on disk by a background update that Claude Code performs. This happens when auto-update is switched on for the marketplace (the plugin catalog) that the plugin came from. The control for it works at the marketplace level, so you can disable auto-update for one marketplace and leave it enabled for another.